**Did the Claude-built visualizations in the IRC's Burkina Faso pilot help anyone besides the data specialists?**

Yes, by Kristy Crabtree's account. Crabtree, global lead of technology for programs at the International Rescue Committee (IRC), told Anthropic that the quality of the visualizations made it easier for non-measurement staff, such as health professionals, to engage with the information than a pivot table did. She also pointed to the teams' ability to adjust and adapt the visualizations over time. In her words, this meant "they could have better discussions about the data than they had ever had before."